An import-paperwork product runs three agents together in one session, for Europe, Asia and the Americas. Its developer has 200 different country-and-commodity playbooks for each region and reads the platform's cap of 500 as comfortable room for every agent.

The cap is not per agent. In Claude Managed Agents, such playbooks are skills (reusable, filesystem-based resources that load on demand), and the maximum is 500 skills per session, counted once across all the agents in that session. Three agents with 200 distinct skills each come to 600, which is over the limit even though no single agent is near 500.

The number to check is therefore the session-wide total. This developer can merge closely related playbooks into fewer skills until the session holds 500 or fewer, or run the regions in separate sessions so that each session carries only the skills it needs.